**Saw `cacheControl:` autocomplete as a named argument on `messages->create()` in the Anthropic PHP SDK. What does it do up there, outside any block?**

It places the prompt cache marker for you. `$client->messages->create(...)` accepts a top-level `cacheControl:` argument, and with it the marker lands automatically on the last cacheable block of your request to Claude. You don't have to work out which block that is.

The alternative is explicit placement, where you put the key on a block yourself:

```php
system: [
    ['type' => 'text', 'text' => $longSystemPrompt, 'cacheControl' => ['type' => 'ephemeral']],
],
```

Use the top-level argument when the last cacheable block is the spot you want, and the per-block key when you want to pick the block, such as the end of a system prompt.